To get an agent working on their ticketing kiosk software, two developers at a museum have been pasting source files into prompts. They are now tempted to drop an access token into the agent's workspace so it can push its own fixes.

Self-hosted Claude Managed Agents makes both workarounds unnecessary. A session can start with the Git repository already cloned in its sandbox, the environment where the agent works, so the agent can read the code and push changes. The token stays out of that sandbox. The team's self-hosted server relays the Git traffic and adds the access token as the traffic passes through. One condition applies: sessions can use only the Git hosts that the team has allowed, so the host that holds the kiosk code has to be allowed first.